`build-manifest.mjs`, from the claude-for-msft-365-install plugin, builds a Claude Outlook add-in manifest for a US Gov DoD tenant when it receives the `outlook` host, the keys of the chosen cloud provider, `entra_sso=1`, the tenant's own Entra app in `graph_client_id`, and `graph_cloud=us-gov-dod`. A GCC-High manifest uses the same command without `graph_cloud`.

```bash
node "${CLAUDE_PLUGIN_ROOT}/scripts/build-manifest.mjs" outlook manifest-outlook.xml \
  <provider keys> entra_sso=1 graph_client_id=<your-app-guid> graph_cloud=us-gov-dod
```